`oauth_scope` and `organization_role` jointly cap a token that a Workload Identity Federation rule issues on the Claude API. The first is set on the rule, the second on the service account that the rule targets, and the token receives only what both allow. In the Anthropic Terraform provider, `organization_role` is an optional argument of `anthropic_service_account` that sets the account's role in the organization. This block omits it, so the account gets the default role, `developer`:

```hcl
resource "anthropic_service_account" "ci" {
  name        = "research-ci"
  description = "Deploys the research team's agents from CI."
}
```